A pipeline just reported that a credential was added, and you want to know whether the key actually works. The real test is a request to Claude in a Slack channel with the Bundle attached, made after a wait of about a minute, asking it to use the service. This step is needed because the Claude Tag API (beta, Claude Enterprise organizations only) creates a Claude Tag Bundle credential without testing its secret at the service.